**Do I need to parse server-sent events by hand to stream Claude Opus 5.6 from the Anthropic Python SDK?**

Not for plain text. The Python SDK offers `client.messages.stream(...)`, which you open as a context manager in a `with` statement. The resulting object has a `text_stream` that you loop over to get the text as it arrives:

```python
import anthropic

client = anthropic.Anthropic()

with client.messages.stream(
    max_tokens=1024,
    messages=[{"role": "user", "content": "Hello"}],
    model="claude-opus-5-6",
) as stream:
    for text in stream.text_stream:
        print(text, end="", flush=True)
```

The `max_tokens`, `messages` and `model` arguments are the same ones you'd pass to `messages.create`. In the `print` call, `end=""` keeps the fragments on one line and `flush=True` displays each one immediately.